**Can I put Anthropic's published savings figures straight into my forecast?**

*I noted some per-model numbers a while back and planned to reuse them for our Claude API budget.*

Treat them as a guide to direction and rough size. Anthropic's published cost-saving measurements are directional and carry no guarantee. The per-model figures also change with each model release, so your notes may already be stale. Get current values from the Pricing and Cost Optimization pages, and prefer those pages wherever they differ from a measured figure you saw quoted earlier. Even a current figure describes Anthropic's runs. A number becomes true for your project only when you validate it on the project itself.